**Q: Say a Claude Code routine fires on a GitHub pull request, and later someone comments or CI goes red. My understanding is that the same session hears about it. Is that correct?**

That is correct. In a GitHub routine, which is a Claude Code automation subscribed to GitHub repository events, Claude opens one session per pull request (PR). It then continues to feed updates from that PR into the session, so it can address follow-ups like comments and CI failures. Sessions are created only for PRs that match the filters you set, and each matching PR gets a new session of its own. Anthropic described this behavior when it introduced routines in research preview on April 14, 2026.